Amara's nonprofit is building a volunteer-scheduling app, and the developers have agreed to work from a specification that tests and code must match. She has the repository open and wants to know what the first setup step is and what it will put there.

The team chose SpecSheriff, a plugin in the Claude marketplace, and the skill for this moment is spec-init. Its listing says to use it when a project takes up the method. It sets a repository up for SpecSheriff in four respects: the git hooks, the plugin declared for every clone, the settings, and the project's own guidelines, which name the owner. The second item matters to Amara because several developers clone the repository, and the declaration covers each clone. The fourth means the guidelines written during spec-init will state who the owner is.